**How to deploy the Agent Battle event server on Fly.io**

Agent Battle is a Claude Managed Agents workshop demo in the GitHub repository anthropics/cwc-workshops, and its event server runs the leaderboard and relays the cloud agents to participants' Minecraft bots. The server's README recommends Fly.io, citing a stable URL, a cost of about $5 a month, deployment in minutes, a restart button in the dashboard and an available Tokyo region.

1. From `agent-battle/event`, create the app and volume, set the secrets and deploy:

```bash
fly launch --copy-config --no-deploy
fly volumes create event_data --size 1 --region nrt
fly secrets set \
  WORKSHOP_KEY=$(openssl rand -hex 16) \
  ADMIN_KEY=$(openssl rand -hex 16) \
  MC_SEED=611578087908456433 \
  EVENT_NAME="Agent Battle — Tokyo" \
  PUBLIC_URL=https://<app-name>.fly.dev
fly deploy
```

2. Check what each value does. `MC_SEED`, the shared world seed, is required. `PUBLIC_URL` is recommended and feeds the join panel and share block. `EVENT_NAME` is an optional display name for the cast view. Other optional variables are `PORT` (default 8888), `DATA_DIR` (default `./data`, where the board snapshot is kept and a volume belongs) and `REPO_URL` / `REPO_DIR` (shown on the join panel and QR code).

3. Save both generated keys. `WORKSHOP_KEY` is the shared secret bots use to POST scores and register with the relay; without it, access is open. Copy it into the repo's `.env.event` under the name `LEADERBOARD_KEY`. `ADMIN_KEY` guards `/admin` and `/api/admin/*`, stays with the presenter and must differ from the workshop key. Omitting it while `WORKSHOP_KEY` is set makes the server generate an unguessable ephemeral key, never the workshop key, so the panel stays unreachable until you set one.

4. Add `EVENT_URL='https://<app-name>.fly.dev'` to `.env.event` and push. That URL never changes, and the board snapshot lives on the volume.